**Q: I want Claude Desktop on 3P to log people in with our company's OpenID Connect provider and pass that on to our gateway. Where does the provider go, and does the gateway have to do anything?**

Describe the provider in the `inferenceIdpOidc` object, available in Claude Desktop on third-party (3P) since version 2.7032.0. The app uses it when `inferenceCredentialKind` is `external-idp`. At the provider, register the redirect URI that matches your sign-in flow, which `inferenceIdpAuthFlow` selects (`browser` or `broker`).

After sign-in, the user's token travels to your gateway, proxy, or server as the Bearer credential. That receiving side has one essential job: it must check the token's audience, the `aud` claim. Without that check, it accepts any token issued from your tenant.